**I saved every variable from install day in a notes file, identity token included. Can I paste them all back in to rotate my MCP tunnel token?**

The identity token can't be reused. For MCP tunnels on Claude Platform (research preview) running on Docker Compose with programmatic access, the `ANTHROPIC_IDENTITY_TOKEN` from install will have expired, so mint a fresh one before re-running the setup component. The federation rule ID and organization ID get exported as well, and two more variables are conditional:

```bash
export ANTHROPIC_FEDERATION_RULE_ID=fdrl_...
export ANTHROPIC_ORGANIZATION_ID=00000000-0000-0000-0000-000000000000
export ANTHROPIC_IDENTITY_TOKEN=...          # re-minted
# export TUNNEL_ID=tnl_...
# export ANTHROPIC_WORKSPACE_ID=wrkspc_...
```

Uncomment `TUNNEL_ID` only if you set it during install. Uncomment `ANTHROPIC_WORKSPACE_ID` if your Workload Identity Federation rule is workspace-scoped.